"I wrote the values to the registry on four hundred PCs and nothing happened," says Hana, a systems engineer at a publishing house. Her organization also hands out Claude Desktop's configuration from a central server, which never mentions SSH at all.

That central configuration is the reason. For SSH remote sessions on Windows, Claude Desktop reads `sshTransport`, which chooses the SSH client, and `sshClientPath`, which names the SSH program. An available response from a bootstrap server, or the configuration from the Enterprise Admin Console, replaces both registry values, even if it leaves the keys out.

Hana sets `sshTransport` and `sshClientPath` on the bootstrap server, not only in the registry. An organization on the Enterprise Admin Console sets them in the console. Those values also reach the macOS and Linux devices served from there, so her server returns Windows-only values only to Windows devices.